The `IP validation failed` message from the MCP tunnel proxy in Claude Enterprise is not a reason to disable the check. IP validation should stay on. First find out what the MCP server's hostname resolves to, and judge whether that address is legitimate. Only when it is should you allow another address range so that the proxy accepts the server.